**Okay, so I've got a list of limit values for my workspace, but I honestly can't tell which ones somebody set on the workspace and which ones just come from the org. Do I have to compare numbers?**

No comparison is needed, because `source.type` tells you. In a response from the Claude API's beta List Workspace Rate Limits endpoint (`GET /v1/organizations/workspaces/{workspace_id}/rate_limits`), each item in `limits` has one of two values there:

- `"workspace"` means a workspace-level override is stored, and `value` is that override.
- `"organization"` means no override is stored, so the organization's value applies and `value` equals `org_limit`.

You will see `"organization"` items only when the request sets `include_inherited` to `true`. With the default of `false`, only overrides are listed.